One customer asks what a product costs or whether it is available. In an example set of intent categories for Claude-based ticket routing, that falls under product information, along with feature inquiries and product compatibility questions. Another customer has a how-to question, or wants best practices advice, troubleshooting guidance or assistance using a feature, and that is user guidance. A third sends a complaint, a bug report, a feature request, or general feedback or suggestions, all of which belong to the category named feedback.